**Q: I hit a rough edge while trying the launch-your-agent skill from Anthropic's GitHub. Should I open an issue first, or just send a pull request with my fix?**

Neither route is open. The CONTRIBUTING.md file in anthropics/launch-your-agent calls the repository a "lightweight-track reference release" and says it "is not maintained and is not accepting external contributions (issues or pull requests)." That rules out bug reports filed as issues as well as code submitted as pull requests. The repository holds a Claude Code skill that helps a technical founder build on Claude Managed Agents, and its README gives the same status: "Reference implementation. Not maintained and not accepting contributions."